# Troubleshooting: the Inference hooks circuit breaker won't recover

**Situation.** A Claude Enterprise organization uses Inference hooks, which gate Claude on verdicts from its own AI security server. The team added file checks (beta), the circuit breaker tripped, and it has stayed tripped although the server handles files correctly again.

**Likely cause: the server ignores prompts.** After a trip, recovery checks send only a prompt. A server built solely for file frames, the verdict requests for files, may never answer it. In that case the breaker remains tripped until **Enforce verdicts** is turned back on. Make the server return a verdict for prompts, whatever else it handles. **Test connection** likewise sends only a test prompt, so it shows whether the server answers one.

**Second thing to check: the prompt timeout.** Recovery checks and **Test connection** use **Prompt verdict timeout (ms)**, which is separate from the timeout for file checks. For that reason it can be changed even while **Check prompts and tool calls** is off. It appears under that switch, or under **Failure handling** when the switch isn't shown. The range is 1 to 10,000ms with a default of 5,000ms. The budget includes the entire exchange, and a slower verdict is treated as an unreachable server. Choose the lowest value that the server can reliably meet, then click **Save changes**.

**Why prompt checks stopped too.** Shadow mode has no files-only version and would also end blocking for prompts and tool calls. A team that wants to keep enforcing those can trial file rules by returning `allow` for each file frame and logging the intended verdict. In that setup, failed file frames count toward the breaker, and a trip halts prompt checks as well.